Every Monday, Priya, a growth lead at a meal-kit company, asks the one analyst with Amplitude skills for the same numbers: how many users finished checkout, how many came back, how big the new-subscriber group is. The answers arrive late because the analyst is busy.

Connecting Amplitude to Claude Tag fits this need. Once an admin adds the Amplitude connector, Claude can answer product-analytics questions in any channel where the connector is on. That covers funnel and retention numbers, event segmentation, a user's recent activity, and cohort sizes.

Claude connects with its own credential, held for the organization, not with a person's. The admin supplies it either as a project API key and secret key, which can be limited to read requests, or by signing in as a dedicated Amplitude user. Priya then asks Claude in a channel where the connector is on.